An internal prompt-testing dashboard has a dropdown of Claude models that someone typed in by hand. Teammates also paste model names into a config field, and typos surface only when a run fails. The results table records short alias names, so nobody is sure which exact model produced a result.

The Claude Models API handles all three problems. It can query the available models, which fills the dropdown from live data. It can validate a model ID, so the dashboard can check a pasted name before a run starts. It can also resolve a model alias, an alternative name for a model, to the canonical model ID, which the dashboard can save with each result. The Models API has required no beta header since December 17, 2024.